**Q: I've run security programs for years, and I assumed Anthropic's November 2026 security webinar was only about attacker techniques, with nothing on how to run a team. Was I right?**

No. Program management was one of the announced topics of "The State of Cybersecurity: What Frontier AI Changes for Security Leaders," the Anthropic webinar scheduled for Nov 5, 2026. Anthropic listed the item as "How to update your security program for faster attacks, including SLAs and incentives that encourage teams to scan for vulnerabilities." An SLA is a service-level agreement. Attacker use of AI was also on the agenda, as a separate item based on Anthropic's published threat research, and a third item covered first steps for managing vulnerabilities with Claude.